A founder running a handmade goods marketplace wonders what happens when a shopper tells the assistant they are ready to pay, given that each of her sellers collects payment separately.

In Claude Commerce Agents (anthropics/commerce-agents), the `checkout` tool ends the agent's part by rendering the cart. Nothing in the repository places an order or takes payment. The checkout card supports three handoffs. If checkout is a route in the business's own app, the card links to that route by default and there is nothing to implement. If a platform hosts checkout because its cart API cannot take payment server-side, `checkout_handoff` returns the URL for the cart and the card opens it. The founder's case is the third: `checkout_handoff` returns one entry per seller, and the card shows one link for each.